A developer of an interactive fiction game wants a tidy debugging sample of sessions with Claude Haiku 5.5. His script swaps character names and player text for placeholders in the recorded Claude API requests before he replays them to look for dropped reasoning.

The scrubbed files cannot measure anything reliable. Preserved thinking on Claude Haiku 5.5 ties each `thinking` block, through its `signature`, to the conversation that produced it. The check compares the bytes, so a redaction is itself an edit to earlier content and breaks the measurement.

A valid capture is therefore the conversation exactly as end users had it. The developer removes the substitution step and records untouched request bodies. Because the real text stays in the files, he keeps them outside the repository, works on a machine that may hold that data, and deletes them when finished.